**Decision guide: reusing a browser task in Claude in Chrome**

Claude in Chrome, Anthropic's browser extension for paid plans, has several ways to repeat work. The right one depends on your plan and on which side panel you have: the one that runs as a Claude Cowork session, or the classic one.

**You have written instructions to run again.** Save them as a skill, then type "/" in the side panel to run it. Shortcuts are the older way to reuse instructions.

**You want to demonstrate the steps, and you are on Pro, Max, Ultra, or Team.** Record a skill in Claude for Mac. Workflow recording in the extension exists only in the classic side panel, and a side panel that runs as a Cowork session can't be switched back to classic.

**You want to demonstrate the steps, and your Enterprise organization still has the classic side panel.** Record a workflow, which suits repetitive browser tasks that follow the same pattern every time:

1. Click the record icon in the extension panel.
2. Perform the steps Claude should learn.
3. Stop recording when you finish.
4. Save the workflow as a shortcut for later use.

**You already rely on shortcuts.** A shortcut is a saved prompt or recorded workflow, and it works only in the classic side panel on Team and Enterprise plans. There, you save a prompt that works well as a shortcut, type "/" in the chat, and select it to apply the same instructions. Editing and deleting happen in the extension settings. On Pro and Max plans, shortcuts no longer run, although any you saved can still be viewed and copied in the extension's settings.